A Claude project's documents and files, its role assignments, its sync sources and, where RAG is enabled, its knowledge base all disappear along with the project when it is removed through Anthropic's Compliance API. This is a hard delete that covers the project and all the data associated with it. The endpoint that behaves this way is Delete project, `DELETE /v1/compliance/apps/projects/{project_id}`, and it requires that no chats be attached to the project (409 if there are any).